**Q: Once I give the Breezing connector write permission, Claude just changes our crypto books without checking with me. True?**

Not according to Breezing's listing in the Claude marketplace. It states: "Every tool that changes data is flagged, so Claude asks you to confirm before it writes." Breezing is crypto accounting software, and its connector lets Claude make changes such as assigning accounts to transactions, creating rules for recurring patterns and locking closed periods. Changes of that kind come to you for confirmation first. You also control write access at the key level, because the Breezing API key carries read or write permission per company and can be revoked at any time.